**Refusing Bash commands that begin with `rm`**

To keep Claude Code from running Bash commands that start with `rm` while other commands go through the usual permission flow, check each command before it runs. The script below reads stdin, pulls out the command, and sends a message to stderr with exit code 2 on a match. It also refuses the call when `jq` fails to read the input. Exit 0 here approves nothing and simply makes no decision. Attach the script as a `PreToolUse` command hook on Bash.

```bash
#!/bin/bash
input=$(cat)

# Unreadable input: block
command=$(jq -er '.tool_input.command // ""' <<<"$input") || { echo "Blocked: can't read hook input" >&2; exit 2; }

if [[ "$command" == rm* ]]; then
  echo "Blocked: rm commands are not allowed" >&2
  exit 2  # tool call is prevented
fi

exit 0  # no decision
```